**What's the recommended recovery flow when a Claude message thread expires mid-session?**

Let the API tell you, then rebuild. With the message threads beta on the Claude Messages API, you skip expiry timers altogether:

1. Send the continue request as normal.
2. If it fails with HTTP 404 and the code `thread_not_found`, assemble the full conversation from your own copy, including the new messages you just tried to send.
3. Send that in a new request with `"thread": {"type": "create"}`, restoring `system` and `tools`.
4. Use the `id` of the new response as `previous_message_id` on the following turn.

This sequence is called a replay. The SDK's thread helper performs it for you, while hand-built requests need this branch in your own code.